**Q: I'm new to all this. Our team has an MCP server with some tools we'd love @Claude to use in Slack. How does @Claude get hold of them, and where will they show up?**

You add an MCP connection. In @Claude's configuration, as described by the `config-guide` skill of the claude-tag-troubleshoot plugin, a connection is an authenticated link to an external service, and an MCP connection is the kind that attaches an MCP server to sessions. An admin adds it to an identity profile, the configuration object selected to carry the integration. Once the server is attached, its tools become available in any session where that identity profile applies. The connection takes effect on the next new session, so try the tools in a fresh Slack thread.